Helen assembles the papers that go to directors before each quarterly meeting. Drafts from analysts often arrive long and padded, and she spends evenings cutting them down. She asks what standard applies if Claude drafts a company review.

The portfolio-monitoring skill in Anthropic's anthropics/financial-services repository sets that standard in its notes: "Output should be board-ready — concise, factual, no fluff". Preparing board materials is one of the uses the skill is meant for, and its summary opens with an executive summary limited to one paragraph.

A board-ready draft still needs review. The repository says its agents draft analyst work product for review by a qualified professional, that every output is staged for human sign-off and that users are responsible for verifying outputs. Helen should have the draft checked before it reaches the directors.